**The step that the Console does for you and the Admin API doesn't**

Saving a customer-owned bucket in the Claude Console switches off Anthropic Human Review, but attaching a bucket through the Admin API doesn't do so by itself. Since Enterprise Frontier Safeguards (beta) needs that review off, a script has to ask for it explicitly. Reviewing the workspace's Safety Cases then falls to your own team. Add the instruction to the attach request by setting `inference_data_privacy.human_review` to type `disabled`, as in this Python value for the workspace update:

```python
inference_data_privacy = {
    "safeguards_storage": {
        "type": "external",
        "external_storage_id": "estrg_01SDCCSbTxrXDpWc1phhtcfK",
    },
    "human_review": {"type": "disabled"},
}
```